A developer at a machine shop has a small program on her laptop that looks up part inventories, and it speaks the Model Context Protocol (MCP) over stdio. She has been hand-translating each of its tool definitions into Claude API format. The Anthropic Python SDK's client-side MCP helpers remove that work. `async_mcp_tool`, installed with `pip install "anthropic[mcp]"` (Python 3.10 or later), converts an MCP tool for the SDK's beta tool runner, which executes tools automatically. Given `mcp_client`, an initialized MCP `ClientSession`, she runs this inside an async function:

```python
from anthropic import AsyncAnthropic
from anthropic.lib.tools.mcp import async_mcp_tool

client = AsyncAnthropic()

tools_result = await mcp_client.list_tools()
runner = client.beta.messages.tool_runner(
    model="claude-opus-5-6",
    max_tokens=1024,
    messages=[{"role": "user", "content": "How many M6 bolts are in stock?"}],
    tools=[async_mcp_tool(tool, mcp_client) for tool in tools_result.tools],
)
final_message = await runner.until_done()
```

Awaiting `until_done()` gives her the final message.